**How `mountPath` and `path` combine into the token file location**

Two Pod spec fields determine where an EKS container finds its token for Claude API Workload Identity Federation. The read-only mount supplies the directory:

```yaml
env:
  - name: ANTHROPIC_IDENTITY_TOKEN_FILE
    value: /var/run/secrets/anthropic.com/token
volumeMounts:
  - name: anthropic-token
    mountPath: /var/run/secrets/anthropic.com
    readOnly: true
```

The file name comes from the `anthropic-token` volume, whose `projected.sources` list holds `serviceAccountToken: {audience: https://api.anthropic.com, expirationSeconds: 600, path: token}`. The full path that results goes into `ANTHROPIC_IDENTITY_TOKEN_FILE`.